**How to grade and close out an agent with launch-your-agent**

These steps follow the eval and close-out approach of launch-your-agent, Anthropic's Claude Code skill for Claude Managed Agents (CMA).

**Approve the plan.** Before anything is built, review the "CMA-shaped brief", which has a primitives table, a v1/v2 section and an eval table, and approve it through AskUserQuestion. Primitives appear under their real names (Outcome, Deployment, Vault, Memory store, Evals), each with a plain gloss the first time it is used.

**Bring real past cases.** They become the golden set. Case 1 serves as the build input and the remaining cases are held back. If you have no past cases, today's verified output is saved as case 1 at the close.

**Let the rubric grade.** The rubric is the grader for each run. You are not asked to set a spend limit or to do anything about cost in the Console. The skill notes that runs cost cents, and its only quiet cost default is this iteration bound:

```
max_iterations: 3
```

**Re-run evals before promoting.** A new agent version is promoted to the deployment only after the evals have been run again.

**Finish with `/wrap-up`.** This companion skill congratulates you, reopens the overview page, and shows the run log along with a recap table of primitives that includes live IDs. It then proposes 1–2 tailored extensions. Its hygiene sweep corrects what it can without comment and tells you only about items you must act on. Ask if you want cost notes, since none are given otherwise. The recap and dashboard name the model by its full slug, for example `claude-opus-5-5`, instead of "Opus-class".